A vending-machine operator's restocking planner reads `event.error` when a large agent job ends, gets `undefined`, and prints nothing useful. The developer also wonders whether writing the failure text to the log would dump job content into it.

In Claude Managed Agents (beta), the `workflow_run.status_ended` event of a dynamic workflow run has no top-level `error` field. The details are nested under `result`, and they exist only when `result.type` is `"error"`:

```typescript
// TypeScript; event is the parsed workflow_run.status_ended payload
if (event.result.type === "error") {
  console.error(event.result.error.type, event.result.error.message);
}
```

Results of type `completed` or `stopped` have no `result.error`, so the check on `result.type` must come first. As for the log, `message` is a short sentence written by the server with no content from the run, and it is safe to record.